An evaluation question that asks for a paper's name can be confused by papers published later, so it has to be specific enough to rule them out. The same concern applies to every answer in a test of an MCP server: it should rest on context unlikely to change. Ended conversations, launched projects and answered questions are "closed" concepts that keep returning one result, and a fixed time window in the question offers further protection. Anthropic's mcp-builder skill sets out this stability rule in its MCP Server Evaluation Guide, found in the anthropics/skills repository.